A developer at a market research firm is about to write a job that periodically asks the model to recap a long agent conversation and then splices the recap over the old messages. The Claude API can do this work on the server.

The feature is server-side compaction. It is enabled by adding `{"type": "compact_20260112"}` to the `context_management.edits` array, the same array that holds context editing entries such as tool use clearing. Once the conversation crosses the token threshold, the API summarizes older turns in place. The default threshold is 150K input tokens.

In the Python SDK, these arguments go to `client.beta.messages.create`:

```python
betas=["context-management-2025-06-27", "compact-2026-01-12"],
context_management={"edits": [{"type": "compact_20260112"}]},
```

With these in place, the developer's agent loop needs no hand-written recap step for threshold-based summarizing.